**Q: After IT deployed a policy that had nothing to do with updates, the Release channel option disappeared from my Claude Desktop. I was on Latest. Will I get downgraded?**

You won't be rolled back. A device already on the Latest channel keeps its current version until a newer Stable version comes out.

The missing option is expected. Setting any Claude Desktop policy key hides the Release channel setting, and that device follows Stable. The key doesn't have to concern updates: one such as `effortLevel` or `isLocalDevMcpEnabled` has the same effect as `disableAutoUpdates`. These keys are system policies that administrators on Team or Enterprise plans deploy with configuration profiles on macOS or with Group Policy or Intune on Windows.